**The three `GET` endpoints of the Claude Files API**

ListFiles, GetFile and DownloadFile are all `GET` requests, and the length of the path decides which one runs.

```
GET /v1/files                      ListFiles
GET /v1/files/{file_id}            GetFile
GET /v1/files/{file_id}/content    DownloadFile
```

ListFiles returns a list of files. GetFile narrows the request to one file and returns its metadata. DownloadFile goes one segment further and returns that file's content. The Claude Files API is out of beta, so these reads carry no beta header requirement.